Where the code runs decides which credential it should use for the Claude API, and code inside an iOS or macOS app has a method of its own. After the app is registered, requests to Claude can leave directly from the device, using a short-lived access token for one workspace. Claude Platform calls this method App Attest.